**Comparison: provider- and credential-specific changes in Claude Code 2.1.318**

Some changes in Claude Code 2.1.318 apply only to a certain sign-in method, gateway setup or provider. The table sets them side by side.

| Setup | What changed in 2.1.318 | Where it shows |
|---|---|---|
| Stored claude.ai sign-in | The date that the sign-in ends is reported | `loginExpiresAt` in `claude auth status`; `credential_expires_at` in `claude -p` JSON results |
| Stored claude.ai sign-in near its end | One-line warning, from 10 days before the end | stderr of `claude -p` text output |
| Claude apps gateway with a Google federation (`external_account`) credentials file | Warning when the access token is about to expire | Gateway log |
| Claude apps gateway with `mantle` upstreams | `assume_role` added | On the upstream |
| Bedrock, Vertex, Foundry, or telemetry off | A summary can wait up to 5 minutes for the subagent's pending response on a cold prompt cache | Subagent progress summaries |

Two rows are expiry warnings, and they differ in place and timing. The claude.ai warning comes from `claude -p` and has a stated lead time of 10 days. The Google token warning goes to the gateway's log when expiry is close.

The `assume_role` addition covers a role held in another AWS account and per-developer AWS cost attribution.

Gateway log hints about `listen.trusted_proxies` improved in the same release. They say that a proxy belongs on the list only if it adds the connecting address to `X-Forwarded-For` itself.